**TRES ledger link, Transactions tab: does the path need something like a tab name after /ledger?**

It doesn't. According to the `tres-ledger-link` skill in the TRES Finance plugin for Claude Code, the base path is always this one, with your organization's subdomain filled in:

```
https://<org-subdomain>.tres.finance/ledger
```

Nothing follows `/ledger` in the path, because that bare path already is the Transactions tab. Filters go into a query string that starts with `?`. For example, a link that turns on two boolean filters looks like this:

```
https://<org-subdomain>.tres.finance/ledger?showSpam=true&missingFiat=true
```